Weeks after joining a Model Context Protocol (MCP) group, a new maintainer is still chasing three separate people for her account, a project email address, and the right permissions. She also has suggestions for the site where the project votes. Both concerns belong with the MCP Infrastructure Working Group, which maintains MCP's shared infrastructure. Its initial deliverables include improving account, email, and permission provisioning, and improving MCP's planning, voting, and meeting services. Those services are at plan.modelcontextprotocol.io, voting.modelcontextprotocol.io, and meet.modelcontextprotocol.io, and the group improves them together with their current owners. A suggestion about how the voting site works fits this scope. A suggestion to change the voting rules does not, because setting voting rules is out of scope for the group.